Four checks come before a status email goes to outside counsel: whether it holds privileged content the sender did not mean to share beyond the engagement circle, whether the facts are right, whether the tone fits, and whether the budget posture is correct. In Anthropic's claude-for-legal repository, these checks are listed in a closing note that also marks the email as a draft awaiting attorney review. That note is the send gate of the litigation-legal plugin's `/oc-status` skill.